Someone who runs a Model Context Protocol (MCP) server for one specific scientific software package, code or dataset holds useful material for the community's collection of use cases. Constructing or maintaining that server, however, does not count as protocol work. For this reason the MCP Scientific Computing Interest Group values such servers as input but excludes "Building or maintaining domain MCP servers" from its scope.